Getting digital twins (models of a company's users) ready from scratch takes two stages. First comes a workspace: a user without one tells Claude "set me up on august", names it, chooses a vertical, and Claude creates it right away. Second, the user connects their data so that twins can be built from that user data. This is the setup described in the Claude marketplace listing for the august connector.